Suppose a Model Context Protocol (MCP) maintainer discovers that the release process has been compromised, or that a vulnerability is being actively exploited. Two duties then run in parallel: fixing the problem, and telling a Core Maintainer or Lead Maintainer right away. Escalating does not replace the fix. The place for that immediate notice is the `#security-disclosures` channel on Discord.